**`--parent-proxy` in srt-proxy**

`--parent-proxy <url>` is a flag of `srt-proxy`, the standalone HTTP proxy of Anthropic Sandbox Runtime, in which a separate process called the decider rules on each request. With the flag set, every allowed request leaves in a CONNECT tunnel through the named parent proxy. The decider's header edits and credential are applied before the request enters that tunnel. No traffic bypasses the parent: `srt-proxy` has no fallback when the parent is down, it ignores `NO_PROXY`, and it refuses plain HTTP.